**knock-migrate-to-knock**

knock-migrate-to-knock is a skill in the Knock plugin for Claude, which provides skills and MCP tools for building notifications with Knock. The skill investigates the messaging infrastructure that already exists in a codebase and recommends how it maps to Knock. Its description in the claude.com marketplace says to use it when migrating from Braze, Courier, Customer.io, Iterable, SendGrid or custom notification code.